**Keeping users informed during extended agent runs**

Auditing a large repository can take an agent many consecutive tool calls, and its users may hear little along the way. With Claude Mythos 5.2, Claude Sonnet 5.6 or another supported model on Claude Platform, the short notes that precede tool calls arrive less often in lengthy sequences. Adding a request for them to the system prompt is one way to get more. The reduced frequency is known behavior of progress updates (beta) in long chains of tool calls.